**Showing Claude a picture through the Messages API**

A developer who wants Claude to look at a picture as well as read words can use an ordinary Messages API request. The `user` message's `content` is written as an array of blocks instead of a single string. One entry in that array carries the picture inside a `source` object, and that entry is the image content block, marked `"type": "image"`. In Python, with `image_data` holding a base64-encoded JPEG:

```python
content = [
    {
        "type": "image",
        "source": {"type": "base64", "media_type": "image/jpeg", "data": image_data},
    },
    {"type": "text", "text": "What is in the above image?"},
]
messages = [{"role": "user", "content": content}]
```